Two credentials can be confused when a company prepares to offer Enterprise Frontier Safeguards (EFS) on Claude Platform by API: one serves onboarding calls, and the other authenticates the storage setup requests. Connecting the company's bucket and creating its EFS workspace take the second kind, not the onboarding one. The procedure for both tasks is the set of Admin API steps for customer-owned storage.